**Is the response with the summary saved in my thread?**

*Q: My message thread hit the compaction trigger and I got the summary back. I saved that response's `id` as my new position. Good to go?*

Discard that plan: a continue request from that `id` returns a 404 error. When a Claude message thread with threshold compaction (beta) reaches its trigger, the API stores neither the response carrying the `compaction` block nor the messages of that request. Threads are also append-only, so earlier turns can't be swapped for the summary in place. The route forward is a new thread created from the summary. One caution if you use async tools: a tool call that is still running at that point can't deliver its later results to the new thread.